# Worked Example: A Diagnostics Page Before a Zoom Meeting

Suppose a developer has a web app that joins meetings through the Zoom Meeting SDK and wants users to check their setup first. This matches the first of four scenarios listed by the `probe-sdk` skill in the partner-built Zoom plugin for Claude (in Anthropic's knowledge-work-plugins repository): a pre-join diagnostics page placed before the Meeting SDK join action.

The page follows the skill's six-step lifecycle for the Zoom Probe SDK. It initializes `Prober` / `Reporter`, then requests media permissions and enumerates devices. Next it runs targeted diagnostics, followed by a comprehensive network diagnostic whose stats are streamed to the UI. The page then produces a final report and applies readiness gates, and the last step is to stop and clean up.

To connect the result to the join action, the skill chains with the `meeting-sdk` web skill for a meeting pre-join gate. Had the app been built around a video session, the matching chain would be the `video-sdk` web skill, used as a video session readiness gate. If the developer later wants a backend that ingests telemetry or reports, the skill points to `rivet-sdk` and `rest-api` together.

Three other scenarios appear in the skill's list. A support workflow captures a structured report for customer troubleshooting. A device certification flow serves kiosk or controlled endpoint environments. Browser capability gating decides access to advanced media features.